**`x-claude-code-agent-id` and `x-claude-code-parent-agent-id`**

`x-claude-code-agent-id` is a Claude Code request header that identifies the subagent issuing a request. A subagent is an agent Claude Code spawned inside the session, and the header is present only on requests from such agents. Combined with the session ID in `x-claude-code-session-id`, it lets an LLM gateway attribute cost to parallel agents. Its companion, `x-claude-code-parent-agent-id`, identifies the agent that spawned the requesting agent, and it appears only for nested agents.